**Q: What does Claude actually get out of MYOB or NetSuite when it runs a month-end close?**

In the month-end-prep skill of Anthropic's Small Business plugin, the two ledgers supply different things. MYOB provides the P&L (profit and loss statement), the AR and AP balances (accounts receivable and accounts payable), and sales totals. It provides no bank balances, so the bank side of the close comes from a statement upload. NetSuite provides the P&L and the register, which the skill reads through reports and SuiteQL. The skill's documentation describes NetSuite as common at the larger end of the small-business segment. Either ledger can run the close when it is the one connected.